**Keys match, links match, roles match, and Keycloak still gives `invalid_grant` for a valid tool call from self-hosted Claude Managed Agents. What else is there to look at?**

Compare the clocks. When a call that must work gets an `answer` of `invalid_grant` or `invalid_client` in the session's deployment log, the clocks can be the cause. The clock on Keycloak and the clocks on the deployment's servers need to differ by less than 30 seconds.

Context matters for `invalid_grant`. It is the required result while you have deliberately changed the **Custom audience mapping** value as a test. It signals a problem when the call should succeed, such as after you undo that change. The clocks are one possible cause in that case, not the only one.